The TRES Finance `bulkFiatEdit` mutation, as used by the tres-cost-basis skill for Claude Code, takes five required arguments: `assetClassId` (Int), `currency`, `startDate`, `endDate` and `unitPrice` (Float). A sixth, the Boolean `updateExistingFiat`, is optional. The mutation returns `success` and `message`. Claude finds the `assetClassId` by first querying `assetClass` by symbol.

```graphql
mutation BulkFiatEdit(
  $assetClassId: Int!,
  $currency: Currency!,
  $startDate: Date!,
  $endDate: Date!,
  $unitPrice: Float!,
  $updateExistingFiat: Boolean
) {
  bulkFiatEdit(
    assetClassId: $assetClassId,
    currency: $currency,
    startDate: $startDate,
    endDate: $endDate,
    unitPrice: $unitPrice,
    updateExistingFiat: $updateExistingFiat
  ) {
    success
    message
  }
}
```